**`Beta`-prefixed Files types and the releases that introduced them**

`Beta`-prefixed type names are what the beta Files namespace of an Anthropic SDK returns from the release that dropped the `files-api-2025-04-14` header, such as Python 1.2.0 or Go 1.68.0. Their shapes are the same as the stable namespace's. In earlier releases, the beta namespace's types instead match the shapes that `files-api-2025-04-14` returns. A codebase that depends on those earlier types should stay on an older release until it has migrated off them.